**The Base64 format for `Mcp-Param-{Name}` headers**

`=?base64?{Base64EncodedValue}?=` is the format that a Model Context Protocol (MCP) client uses for a tool parameter value that cannot be safely represented as a plain ASCII header value. In the Streamable HTTP transport of protocol version 2026-07-28, the client MUST Base64-encode the value's UTF-8 representation in such cases, for example when it has non-ASCII characters, control characters, or leading or trailing whitespace:

```text
Mcp-Param-{Name}: =?base64?{Base64EncodedValue}?=
```

The rule follows from RFC 9110, which limits header field values to visible ASCII (0x21-0x7E), space (0x20) and horizontal tab (0x09).